**If Claude sends a malformed address, or one with backslashes in it, what does Anthropic's example URL check do?**

Backslashes get converted and unparseable URLs get refused. The example policy for the SDK browser toolset (beta), which is not a production policy, turns `\` into `/` before parsing because a browser reads it that way in a web URL.

The Python version catches the parse error:

```python
try:
    parts = urlsplit(with_scheme.replace("\\", "/"))
except ValueError:
    return False
```

The TypeScript version relies on `URL.parse` with optional chaining:

```typescript
const parsed = URL.parse(withScheme.replaceAll("\\", "/"));
const host = parsed?.hostname ?? "";
```

After a failed parse, `host` is an empty string, and the tests `parsed?.protocol === "http:"` and `parsed?.protocol === "https:"` are both false, so the URL doesn't pass. `with_scheme` (`withScheme`) is the URL with `https://` added if it lacked a scheme.